Two blanks remain in the settings file of a brewery batch-log analyzer: one for "our ID with Anthropic" and one for "where the brewer comes back to." Both belong to the OAuth app that the developer registers in the Claude Console for Linked billing, the beta feature through which breweries pay for Claude usage from their own Claude organization.

The app ties the two values together. The redirect URI is the address inside the product that receives the browser once a customer approves, and it has to follow the redirect URI rules. The developer enters it when creating the app.

The client ID comes from Anthropic. It appears as **Client ID** at the top of the app's page, where it can be copied, and it begins with `clid_`. It is a public value, not a secret.